**Q: I'm building a little dashboard and would love to show git-style stats, like lines added and removed, whenever my agent writes a file. Do I have to compute those myself?**

Not always. The output of the `Write` tool in the Python Agent SDK can include `gitDiff`, an optional git diff summary for the file. When it is there, it has these keys:

- `filename`: the file's name, as a string
- `status`: either `"modified"` or `"added"`
- `additions`, `deletions` and `changes`: integers
- `patch`: the patch, as a string
- `repository`: the GitHub owner/repo when available, otherwise `None`

Because `gitDiff` is optional, your dashboard should cope with writes that have no summary, and with a summary whose `repository` is `None`.